**Pointing a Ruby client at the quickstart weather server**

After finishing the weather server from the Model Context Protocol (MCP) server quickstart, you need a way to tell a client which server to use. In the Ruby version of the "Build an MCP client" tutorial, that choice is made at startup: the server script's location follows the client's filename, `client.rb`, and the whole command runs through `bundle exec ruby`.

```bash
bundle exec ruby client.rb /path/to/weather-server-ruby/weather.rb
```

Replace `/path/to/` with the directory that holds the weather project on your machine.